**Q: Windows PowerShell 5.1, Claude Code install, `Could not create SSL/TLS secure channel`. Fix?**

The message means the TLS handshake failed. In Windows PowerShell 5.1, enable TLS 1.2 first:

```powershell
[Net.ServicePointManager]::SecurityProtocol = [Net.SecurityProtocolType]::Tls12
```

Then launch the Claude Code installer from that same window, not a new one:

```powershell
irm https://claude.ai/install.ps1 | iex
```

The same step is worth trying for the similar PowerShell message `Could not establish trust relationship for the SSL/TLS secure channel`. If the error persists on a company network, a proxy that performs TLS inspection may be the cause. The PowerShell installer validates TLS against the Windows certificate store, so the proxy's CA certificate needs to be in that store.